Compacting with the Claude SDK tool runner (beta) is done in one of two ways: on the server (beta `compact-2026-01-12`, a `compact_20260112` edit in `context_management`) or on demand before the next turn (beta `compact-2026-09-04`, where the model, platform and SDK version support it). Older agent code may rely on a third way that no longer exists from Python SDK 1.0.0, nor in TypeScript and Ruby releases sending API version `2026-10-21`. That removed feature is the runner's client-side compaction option.